About two months separated a deprecation notice of April 14, 2026 from the Claude API retirement it scheduled for June 15, 2026. A team auditing its code for affected model IDs had two strings to search for. One was `claude-sonnet-4-20250514`, which is Claude Sonnet 4, with Claude Sonnet 4.6 as the recommended replacement. The other was `claude-opus-4-20250514`, which is Claude Opus 4, with Claude Opus 4.8 as the recommended replacement.